A marketing agency logs token counts per client, and one entry looks low: it was recorded the instant a staff member aborted a memory cleanup, and a later lookup shows a larger figure. The cleanup was a dream, the research-preview Claude Managed Agents job that reorganizes an agent's memory store. Cancellation changes `status` immediately, but `usage` might keep updating for a few seconds as in-flight work winds down.

The final count comes from polling until `usage` stops changing. One way in the Python SDK compares successive reads:

```python
import time

client.beta.dreams.cancel(dream.id)
previous = None
while True:
    dream = client.beta.dreams.retrieve(dream.id)
    if dream.usage == previous:
        break
    previous = dream.usage
    time.sleep(10)
```

The agency then logs `dream.usage` from the last read instead of the numbers seen at the moment of cancellation.